The Jackson annotation `@JsonPropertyDescription` adds descriptive text for a single field or getter method to the structured outputs schema that the Claude Java SDK derives from a class:

```java
import com.fasterxml.jackson.annotation.JsonPropertyDescription;

static class Person {
    @JsonPropertyDescription("The year the person died, or 'present' if the person is living.")
    public String deathYear;
}
```

Its counterpart, `@JsonClassDescription`, attaches a description to an entire class rather than to one member.